Claude Opus 5.6 and Claude Sonnet 5.6 are both available on three cloud platforms: AWS, Google Cloud, and Microsoft Foundry. Anthropic's changelog listed these in addition to the other places where the models can be used, namely the Claude apps, Claude Code, and the Claude Platform. The cloud availability covers both models, not just one of them.